Workspaces, the environments that Anthropic added to the Anthropic API Console on September 10, 2024, each have rate limits that a developer can adjust independently. One condition applies: the adjustments must stay within the overall organization rate limits. Anthropic gives the reason for the capability as better management of the load across various Claude deployments.